**The Salesforce `Lead` sObject and its conversion fields**

`Lead` is one of the common Salesforce sObjects (object types) described in the salesforce-api skill reference of the claude-tag-plugins repository. Its everyday fields are `FirstName`, `LastName`, `Email`, `Company`, `Status`, `LeadSource`, `Rating` and `OwnerId`. Four more fields concern conversion: the flag `IsConverted` and the three IDs `ConvertedAccountId`, `ConvertedContactId` and `ConvertedOpportunityId`, which name an account, a contact and an opportunity respectively.